Calling the Claude API from your own computer can begin in a web browser. The `ant` command-line tool sends you through OAuth against the Claude Console and keeps the credentials that come back. You start that flow with `ant auth login`. To find the saved credentials afterward, look under the configuration directory, `$ANTHROPIC_CONFIG_DIR`. The default path for that directory is specific to the operating system that you use.